**`items.sources.instructions` is a list**

`items.sources.instructions`, part of the `anthropic_beta_claude_tag_slack_workspaces` data source in the Anthropic Terraform provider (public beta), has the type Attributes List. The other five members of `sources`, the attribute that records which settings level each setting comes from, are plain Attributes. This one lists every settings level that contributes text to `instructions`, broadest first, in the order their text is joined. When no level contributes any text, the list is empty.

```hcl
data "anthropic_beta_claude_tag_slack_workspaces" "all" {
  include_inherited = true
}

output "instruction_levels" {
  value = data.anthropic_beta_claude_tag_slack_workspaces.all.items[*].sources.instructions
}
```